A head of support at a payroll software company has help articles in one place and internal notes in another. Customers now also send AI tools to look things up, and she wants a single platform that serves all three audiences. While browsing the Claude Marketplace at claude.com/marketplace, she finds Mintlify, listed there as a "Self-Updating Documentation Platform" powered by Claude.

The listing describes Mintlify as a knowledge platform. Companies use it to create documentation and internal knowledge and to share both with customers, internal teams, and AI agents. Those three groups match her situation: customers who read the help articles, colleagues who rely on the notes, and the automated tools that customers use. The listing states its aim this way: "Give customers and their AI agents accurate answers from documentation that updates itself."